**Q: OpenSTAAD MCP Server: how many tools, and what are they called?**

Five. The OpenSTAAD MCP Server, the plugin that Bentley Systems Inc. makes for using Claude with STAAD.Pro via the OpenSTAAD API, exposes these tools, in the order that its Claude marketplace listing gives them:

- `discover_api`
- `read_skills`
- `list_instances`
- `execute_code`
- `get_status`

All five names are written in lowercase with an underscore between the two words. The server that provides them requires STAAD.Pro to be installed locally and running.